CourtListener, the Free Law Project's plugin for Claude, includes three citation tools among the 14 tools in its marketplace listing:

- `extract_citations`
- `analyze_citations`
- `resume_citation_analysis`

The listing's description says that the plugin can extract legal citations and verify them against a canonical database, and it counts citation data among the material that Claude can access.